A bioinformatics analyst heard from a colleague that Claude can be made to check an analysis it has just finished. He is in a Claude chat where Claude Science, the add-on tools for scientific research, has executed code on his gene expression data, and he cannot find where to start that check.

The place to look is the chat's activity panel. The feature his colleague meant is the Claude Science Reviewer, which has Claude check its work. In a chat, he runs the Reviewer from the activity panel once Claude has run code with Claude Science, which has already happened here.

Cowork tasks work differently. There, a user starts a new Cowork task in the Claude desktop app, version 19.56994.0 or later, and after Claude has used Claude Science, selects **Review** in the task's side panel.